**Q: I heard the Compliance API from Anthropic can list members' personal preferences, but that the endpoint is still in beta. Is that right?**

Yes, on both counts. The Compliance API reference includes an operation titled "List organization members' personal preferences", and it states that this endpoint is in beta.

```
GET /v1/compliance/organizations/{org_uuid}/user_preferences
```

The request is scoped to one organization, which you identify with `{org_uuid}` in the path. It is a different route from `GET /v1/compliance/organizations/{org_uuid}/users`, which lists the organization's current user members rather than their preferences.